**Can the GA4 attribution skill from Automations.app tell me which channel actually caused my conversions?**

No, the listing says it works "without causal claims." The skill, ga4-attributed-credit-reconciliation in GA4 Skills by Automations.app, compares Google Analytics 4 (GA4) event-scoped attribution outcomes with session and first-user acquisition, and with model changes. From that comparison it diagnoses fractional credits and reporting discrepancies. It suits a question such as why event-scoped attribution results disagree with a session or first-user acquisition report. It is not meant to establish that a given channel caused an outcome.